**I'm building my first MCP server and want my input forms to come pre-filled. I assumed I'd store a set of form templates on the server. Is that the intended approach?**

That idea was examined and set aside. SEP-1034, the Model Context Protocol proposal created on 2025-07-22, noted that servers could maintain templates separately but rejected this because it adds complexity. The accepted design puts the pre-filled value inside the schema of the elicitation request, which is the message that asks the user for input. A property in `requestedSchema` carries it like this in TypeScript:

```typescript
cc: {
  type: "string",
  title: "CC",
  default: "john@company.com"
}
```

Clients that support defaults should pre-populate the field, while other clients may ignore it. SEP-1034 is a historical record, and the current MCP specification holds the authoritative requirements.